An inventory clerk named Joon has just taken over the catalog for a home goods seller with a TikTok Shop. His job concerns stores, merchandise and orders, and he wants to know which parts of the company's Claude add-on apply to him.

The AfterShip Channels for TikTok Shop plugin for Claude names nine tools on that side of the business. Three concern categories and stores: `get-ecommerce-categories`, `get-ecommerce-stores` and `get-sales-channel-stores`. Products and listings are covered by `get-products` and `get-product-listings`, and orders by `get-orders`. Shop results have their own tool, `get-tiktok-shop-performance`. The remaining pair is `smart-list-products` and `get-smart-list-result`. These sit alongside what the plugin's marketplace listing promises for this work: publishing DTC (direct-to-consumer) or Amazon products to TikTok Shop, keeping inventory, orders and fulfillment in sync, and tracking each shop's performance.